Mei administers Claude Code for a data analytics team. Analysts add plugin catalogs by pasting a GitLab repository's web address, sometimes with a branch name after a `#`, and she wants one such address refused.

In Claude Code v2.1.232 or later, a `url` entry in the `blockedMarketplaces` managed setting handles this case. Those entries also apply when a user adds an `https://` repository URL that Claude Code clones rather than fetches, such as a bare `github.com` or `gitlab.com` repository URL:

```json
{
  "blockedMarketplaces": [
    { "source": "url", "url": "https://gitlab.com/untrusted-org/plugins" }
  ]
}
```

A user can't add that URL once an entry names it. The match ignores the `.git` suffix and any ref appended after `#`, so adding `.git` or `#main` to the address doesn't get past Mei's block.